**Getting the reply after a paused compaction**

After a Claude API request pauses at compaction with a summary, the user's message still needs an answer. The application keeps three messages, namely the prior user turn, the prior assistant turn and the current user message, and puts the summary ahead of them. In this Python fragment, `preserved_messages` is `messages[-3:]` stripped of thinking blocks, and `compaction_block` is the returned summary block. This is the keep-recent-turns approach to threshold compaction, a beta feature.

```python
messages = [{"role": "assistant", "content": [compaction_block]}] + preserved_messages
response = client.beta.messages.create(
    betas=["compact-2026-01-12"],
    model="claude-opus-5-6",
    max_tokens=16000,
    messages=messages,
    context_management={"edits": [{"type": "compact_20260112"}]},
)
```